Hanna's base image for every company VM ships with an SSH server so that administrators can log in. She is now reusing that image for machines that run Claude Code sessions under a dedicated account, and she wonders whether SSH needs any change.

It does. When a Claude Code self-hosted runner runs on a Linux VM behind the self-hosted Agent Proxy (public beta), and that VM runs an SSH server, the runner's user should be denied there. In the example setup for Debian or Ubuntu on x86-64, the runner's user is `claude`, and one command writes the setting:

```bash
echo 'DenyUsers claude' | sudo tee /etc/ssh/sshd_config.d/claude-runner.conf
```

Hanna includes this SSH setting in the VM image, alongside the `claude` user, the egress rule, Claude Code, the proxy's certificate authorities, and the runner unit. The step applies only to VMs that run an SSH server.